Knitters use a pattern assistant in two ways. Some check in after every row, about six minutes apart, and others vanish for most of an hour. The developer resends the same long pattern each time and wants to stop paying full price for it.

Prompt caching on the Claude API stores that repeated prefix for 5 minutes or 1 hour. A third setting keeps the 5-minute cache warm with keep-alive requests, which resend the unchanged prefix with `max_tokens: 0` every 4 minutes.

On Claude Fable 5.1 and Claude Fable 5.2, Anthropic's 20-issue triage tests found keep-alive cheaper than the 1-hour cache with no pauses, with 10% of turns paused, and with every turn paused 6 minutes. At 45-minute pauses the 1-hour cache won on both models. Row-by-row knitters resemble the keep-alive case, and the long absences resemble the 1-hour case.